Duplicates keep appearing. A bookkeeping bot for food trucks registers a vendor with Anthropic at every login, passing the same customer number and expecting to get the existing record back. Each login yields a different ID instead.

Those records are Claude Platform user profiles, and `POST /v1/user_profiles` isn't idempotent. Every call makes a new user profile, even when `reference_id`, your own ID for the end customer, matches an existing one.

The fix is to create the user profile once, before the first request that carries its ID. Onboarding is a common place. With the Python SDK:

```python
import anthropic

client = anthropic.Anthropic()

profile = client.user_profiles.create(
    external_user_details={"reference_id": "truck-2041"},
)

print(profile.id)
```

The bot saves `profile.id` on the vendor's customer record. The login code then reads that stored ID and reuses it.